Librarians at a county branch system want to photograph a shelf and get back the titles readable on the spines. The IT department accesses Claude through Microsoft Foundry, and its developer, having heard that some clouds restrict how pictures are sent, started writing a special code path just in case.

Microsoft Foundry supports vision, Claude's image understanding, for all models through the Messages API. Its availability entry has no note limiting the image source type or the image size. The base64-only rule the developer heard about belongs to Amazon Bedrock, Amazon Bedrock (bedrock-runtime) and Claude Models on Google Cloud (Google managed).

The shelf photo goes into the user message as an `image` content block, preferably ahead of the text prompt, and the spine lettering should be legible and not too small. Foundry's vision entry covers the Messages API alone; Claude Managed Agents is not listed for it.